**Which model runs a scheduled Sonnet task after an organization disables its model**

The newest allowed Sonnet, rather than Opus, is usually what picks up a scheduled Sonnet task once an organization turns off the model that the task was set to use. Sonnet is the changelog's example of a change to all scheduled tasks in that situation. The change was listed under version 2.1.352 for Claude Code on the web.